Crash recovery for local Code sessions was added to third-party (3P) deployments of Claude Desktop in v19.56994.1 (2026-12-22). If the app crashes while Claude is working, Claude continues the work when the user reopens the session. Two cautions came with it: Claude may repeat the step that the crash cut off, and it uses the model provider without asking first.